Getting HIPAA-ready access to the Claude API follows one of two routes, depending on the business associate agreement (BAA) involved. A negotiated BAA goes through the Anthropic sales team. For Anthropic's standard BAA, an eligible organization can complete the step itself by having an organization admin review and execute the agreement in the Claude Console. The place to do so is `platform.claude.com/data-controls/privacy`, the Data privacy page.